Readers of this marketing report meet a short overview first, then a table of metrics, then an account of how performance moved over time. Wins come fourth and weak performers fifth, followed by less obvious observations and, seventh, suggested actions. The headings for those seven parts are Executive Summary, Key Metrics Dashboard, Trend Analysis, What Worked, What Needs Improvement, Insights and Observations, and Recommendations, as laid out by the performance-report skill in Anthropic's Marketing plugin.